The Claude API model IDs for the latest models are:

- Claude Fable 5.2: `claude-fable-5-2`
- Claude Opus 5.6: `claude-opus-5-6`
- Claude Sonnet 5.6: `claude-sonnet-5-6`
- Claude Haiku 5.5: `claude-haiku-5-5`

These identical IDs also apply on Microsoft Foundry, on Claude Platform on AWS, and on Claude Models on Google Cloud, in both its Google managed and Anthropic managed forms.